**My Claude Code `language` setting is a language that dictation doesn't cover. Will `/voice` refuse to start, or switch Claude's answers to English?**

Neither. When the `language` value isn't among the 20 supported dictation languages, `/voice` displays a warning as you enable voice dictation, and dictation falls back to English.

The fallback is limited to speech input. Claude's text responses are unaffected by it, even though dictation and response language share the one `language` setting in Claude Code. In practice, you can leave the setting as it is, dictate your prompts in English, and have the setting go on controlling the language of Claude's replies. To dictate in something other than English, `language` has to name a supported language, such as French (`fr`) or Korean (`ko`).